**Moving background sessions onto an updated Claude Code binary**

After Claude Code has been updated, restarting a background session is a way to put it on the new binary. To do that for running sessions together, use `claude respawn --all`. A stopped session, or any single session you want to restart separately, is handled by passing its short ID: `claude respawn <id>`. That form works in both the running and stopped states, and it resumes the saved conversation when the session has one.